Months into a workplace investigation, a senior associate wants to reconstruct what happened and when, starting with why the file was opened. In the employment-legal plugin from Anthropic's claude-for-legal repository, each matter folder holds `history.md`, which the matter-workspace skill defines as an append-only event log with the most recent entry at the top. When a matter is created, the log is seeded with one dated entry:

```markdown
## [YYYY-MM-DD] — Matter opened

Intake completed. Slug: `[slug]`. Status: active.
```

That entry also takes any initial context worth preserving beyond `matter.md`, the file of parties and key facts. The template's example is "Opened in response to inbound MSA draft from [counterparty]." Since newer entries go on top, the associate finds the opening entry at the bottom.